# Troubleshooting: my Activity Feed shows no `anthropic_access` events

**Symptom:** You read the Compliance API Activity Feed on Claude Platform and find no `anthropic_access` events, the records Access Transparency creates when someone at Anthropic views your data.

The empty result may simply mean that no covered access occurred. Check the following before you conclude that.

**Is Access Transparency on for this workspace?** On Claude Platform, as on Claude Models on Google Cloud (Anthropic managed), it starts for an individual workspace when you turn on Enterprise Frontier Safeguards (EFS), attach a customer-managed key, or turn off Anthropic Human Review there. A workspace with none of those gets no records, unless the feature is on across your whole organization.

**Was it activated recently?** With EFS or Enterprise Data Controls (beta on Claude Platform), activation is automatic and you can't reverse it, but recording can take up to 2 hours to start.

**Is the period you care about recent?** An event can reach the feed as late as 2 business days after the access, so read the feed again once that window has passed.

**Where does the data live?** An empty feed speaks only for what Access Transparency covers. On Claude Platform, data in customer-owned storage currently has no Access Transparency record, so an empty result tells you nothing about it. If that storage is an Amazon S3 bucket, look at AWS CloudTrail in your own AWS account for Anthropic's calls.

**Do you offer EFS to customers?** If so, different Access Transparency rules govern the organization carrying their traffic, and only that one.